According to the usage report for a golf course's tee-time assistant, Claude writes about two tokens per reply, which cannot be right. The reporting code grabs the `usage` object from the first streamed event and ignores the rest.

A streamed Messages API response reports token counts at two points. In a Claude Opus 5 stream that calls a `get_weather` tool, `message_start` contains `"usage":{"input_tokens":472,"output_tokens":2}`, sent before any content block has opened. Near the end, after the text and tool blocks have closed, `message_delta` contains `"usage":{"output_tokens":89}`.

The report picked up the early figure of 2. It should take `input_tokens` (472 in this stream) from `message_start` and the later `output_tokens` (89) from the `message_delta` event that precedes `message_stop`.